**Modal: tier 2 for hosting a Claude Agent SDK agent**

Modal is a managed serverless host, and it is tier 2 in the Claude Cookbook's guide to hosting a Python Claude Agent SDK agent (May 22, 2026). It sits between Docker (tier 1) and Kubernetes (tier 3). You choose Modal when you want a URL for your agent and scale-to-zero without managing infrastructure yourself. The agent code, container image and HTTP interface deployed there are identical to those used at the other two tiers.